A flow, when evaluating a Claude-powered app, is a single use-case or feature, and it is the unit that one eval covers. An app can easily contain ten things worth evaluating, for example a classifier, a summarizer and an agent loop. Each of them calls for its own inputs and its own grading method, so the builder pins down one flow and measures it alone. A grand unified benchmark that spans the whole app is the thing to avoid.